A bookkeeper for an online furniture shop sees translation invoices climb with every word added to the catalog and wants a cost that is easier to forecast. Reversia, which translates Shopify stores with Claude, prices its service differently: it charges a flat monthly subscription rather than per-word rates. The company estimates that this runs 70–80% less than traditional per-word translation pricing for a typical store. That range is Reversia's own estimate, and it refers to a typical store, so the bookkeeper should read it with both conditions in mind. Anthropic's case study describes the estimated saving as enabled by Reversia's Claude-powered flat subscription model. Reversia also applies no per-language surcharge across its 110+ supported languages.